Sales staff at an industrial pump distributor spend their day in claude.ai under the company's Claude Enterprise plan. They keep exporting spec sheets from an internal system and uploading them to chats. A developer has built a Model Context Protocol (MCP) server over that system, but it runs only on the private network, and nobody wants to build a custom app just to reach it.

MCP tunnels on Claude Enterprise serve this audience: an organization's members who work in claude.ai. A tunnel gives Claude a path to the private MCP server, with connections that start inside the company network, so the firewall needs no inbound rules.

To get access, the company asks its Anthropic account team. The research preview request for Claude Platform is a different route, meant for apps and agents built with the Messages API or Claude Managed Agents.